**Q: Why would so many companies mix purchased AI agents with ones they build themselves? It seems simpler to commit to one path.**

Anthropic's 2026 State of AI Agents Report, which found that 47% of organizations took this hybrid approach, suggests that no single approach delivers everything organizations need. Off-the-shelf agents get teams running quickly, but they often lack the customization required for specific workflows or proprietary systems. Fully custom builds offer control and differentiation, but they require significant engineering investment. According to the report, most organizations find value in the middle. They use pre-built agents where those work well and invest development resources only where customization creates meaningful advantage.